No proprietary format has to be learned to tell the Claude API what JSON should come back. A developer describing a shipping record, for instance, uses a widely known schema standard, or a language type that an SDK turns into one. What the platform accepts is bounded, though: there are limitations on the standard's use, and separate limits on how complex a schema may be. Within those bounds, structured outputs support standard JSON Schema.